**Dead code for repeated reads, and garbled characters**

Jonas maintains a file viewer inside a coding assistant. One branch of his code handles the case where Claude reads a file twice and gets a "nothing changed" reply. Separately, old data files sometimes show odd replacement characters, and he cannot tell whether the file or the decoding caused them.

Version 0.3.317 of the Claude Agent SDK for TypeScript touched both problems. It removed the `file_unchanged` variant of `FileReadOutput`, the Read tool's output type in `sdk-tools.d.ts`. A repeated Read returns the file content, so Jonas can delete that branch after upgrading.

The same version added `lossy` to the utf-8 answers of `readFile()`. The field is `true` when decoding replaced bytes that are not valid UTF-8. His viewer can check `lossy` and show a notice that the displayed text differs from the file's actual bytes.